An engineering lead assumes that pulling three fields out of a report is simple enough for the cheapest Claude model. Her deputy insists on the most expensive one. Neither has tested anything.

An eval, meaning the same inputs with expected answers run on each model, settles such disputes. Claude Academy's demo for the fictional consultancy Meridian, recorded in August 2026, ran one prompt over 50 project reports with an accuracy floor (the minimum share of correct cases) of 90%. Claude Sonnet 5 and Claude Opus 5 both got all 50 right. Claude Haiku 4.5 got 42 of 50, which is 84%, and missed the floor.

Those scores apply to that task and that prompt only, and results will differ on newer models. The lead and her deputy should run their own reports through their own prompt and compare each score with their own floor.